**Test harness sees no traffic since we moved to Google Cloud**

*Our integration tests export `ANTHROPIC_BASE_URL` so calls hit a local mock server. After migrating to Claude Models on Google Cloud (Anthropic managed), the mock logs are empty. Did we break something?*

That variable has no effect on this offering. The SDK client for Claude Models on Google Cloud (Anthropic managed) ignores `ANTHROPIC_BASE_URL`. The `ant` CLI likewise sends these requests neither to that variable's value nor to the address given with `--base-url`.

The base URL setting that applies here is `ANTHROPIC_GOOGLE_CLOUD_BASE_URL`, or `--google-cloud-base-url` for `ant`. Left unset, the URL is derived from your project, location, and workspace ID. Setting only the base URL doesn't make `ant` use this offering; it also needs the project, workspace ID, or location set, and `GOOGLE_CLOUD_PROJECT` doesn't count.